Mira upgraded the `Anthropic` package in her company's .NET order-processing service from a 12.x release to a recent 13.x release. The project compiled, but the service crashed on startup at the line that created the client. An internal helper library, last built months earlier, was still in the app.

The crash came from a check in the Anthropic C# SDK. Version 13.11.0 (2026-11-19) made building a client throw `AnthropicException` if the app contains a library compiled against a different major version of `Anthropic`. The major version is the first number, so a library built against 12.x conflicts with an app on 13.x. The check exists because such a library can misbehave without raising any error.

Mira has two fixes. She can upgrade the library to a release that matches her app's major version of `Anthropic`, or, because her team owns the helper's code, she can rebuild it against that version.